**Every single turn fails on my self-hosted Claude Managed Agents quickstart. I've been running `ant` and `docker compose` from one terminal to keep things simple. Related?**

Very possibly. The quickstart has you set `ANTHROPIC_BASE_URL` to `http://127.0.0.1:8400` so that the `ant` CLI reaches your server. Run `docker compose up` in that same terminal and Compose hands the variable to the server, which then calls itself instead of the Claude API. The symptoms are failing turns or a readiness check stuck on `degraded`.

Switch to a terminal where the variable isn't set and run:

```bash
docker compose up -d
```

If that wasn't the cause, the server log shows what failed:

```bash
docker compose logs -f cma-server
```